`format` and `const` both belong to the API-enforced arguments of the `#[Constrained]` attribute in the Claude PHP SDK. The SDK leaves them in the JSON schema that it sends for structured outputs, the feature in which Claude's response follows that schema, so the Claude API enforces them. This differs from arguments such as `minLength`, which the SDK removes and validates itself. An email field is declared like this:

```php
#[Constrained(format: 'email')]
public string $email;
```